`ZoomMtg.join()`, the call that joins a meeting in Zoom Meeting SDK Web Client View, can succeed only partially and leave the screen black. In that case the console shows errors like `Cannot read properties of undefined (reading 'toString')`. The `zoom-meeting-sdk-web-client-view` skill in the partner-built Zoom plugin calls this the "Join Payload Sanitization Gotcha", and its fix is to sanitize the optional fields before calling join.